**Q: I want sessions on our runners to remember things, so I copied memory files into `~/.claude/projects/` in the image. Nothing changed. Shouldn't that enable auto memory?**

A: It won't. Outside Claude Tag sessions, a Claude Code session in a self-hosted environment (public beta, Team and Enterprise plans) runs with auto memory off by default. The runner seeds each session from a snapshot of the host's `~/.claude/`, but that snapshot leaves out `projects/`, the directory that holds auto memory's default storage location. Memory files placed there aren't seeded into sessions, and they don't turn auto memory on. Put instructions that should carry across sessions in the `CLAUDE.md` of your runner image or of the repository.